**A 400 error after overriding the model of a coordinator**

Suppose a Claude Managed Agents (beta) coordinator saved cleanly with its roster of delegate agents, but creating a session with a `model` override now fails with a 400 validation error. One cause is that the override changed an inference geography pin and left the team mismatched. The same 400 appears earlier, on saving the agent, if the coordinator and its members already disagree. To fix either case, give the coordinator and all roster members one shared `model.inference_geo` value, or unset it on all of them.